An estimator at a job shop wants to price a repeat part from the hours that past jobs really took. She worries that some booked hours were never measured and were simply posted from the planned figure.

The data-consolidate skill in Anthropic's Claude for Manufacturing plugin has a step for this, the backflush check, set out in its `join-keys.md` reference. It tests whether operation actuals, the hours booked per operation on a production work order, were posted from the standard rather than measured. The skill tells Claude to run the check in code, over every actuals row, after the join. Each row comes out as `probable_standard` or `recorded`. The result matters for her prices, because routings and operation actuals are the two inputs that the plugin's `quote-build` skill derives machine hours from.